**Impact Reports with Claude: What the Finished Report Contains**

An impact report is the document a nonprofit sends to its board, donors and funders to show what its programs achieved. Claude can write one from raw program data and participant outcomes, combining narrative with data visualizations, insights aimed at particular stakeholders, and authentic success stories. Claude Academy lists this use case, "Write an impact report," at about 15 minutes in Claude.

Claude first analyzes the uploaded data for the strongest evidence of impact. The report it builds has seven parts:

1. **Executive Summary** gives the biggest achievements and key metrics for busy executives.
2. **Program Overview** describes what the organization does, whom it serves and how its programs work.
3. **Outcomes & Impact** presents participant results.
4. **Participant Demographics** shows who was served, with context about community need and reach.
5. **Narrative Elements** are stories and quotes that explain the numbers in human terms.
6. **Financial Overview** summarizes revenue sources and how funds were used.
7. **Forward-Looking Goals** sets next year's objectives, grounded in this year's learnings.

Outcomes & Impact is the data-driven part. Claude picks out the strongest metrics and shows them in tables and charts, using three kinds of comparison: before and after, year-over-year growth, and achievement measured against goals.

The formatting serves two reading styles at once. Intentional typography, a cohesive color palette, professional data visualizations and a clear information hierarchy make each section scannable for donors who skim, while the content stays detailed enough for board members who want depth.